Mei maintains a booking site and moves between devices all day: a borrowed computer, her phone, and her own workstation. She emails herself bug notes until she is back at her desk.

She can instead start a Claude Code cloud session, which runs on cloud infrastructure, from whichever device she has:

* **Browser**: claude.ai/code, also called Claude Code on the web
* **Mobile**: the **Code** tab in the Claude app
* **Desktop app**: select an environment under **Cloud** in the environment selector when starting a session
* **Terminal**: `claude --cloud`

```bash
claude --cloud "Fix the date picker bug on the booking page"
```

The terminal command clones the directory's GitHub remote at the current branch, so Mei pushes local commits first. Cloud sessions need a Pro, Max, Ultra, or Team plan, or an Enterprise seat that includes Claude Code.